**`total_net_spend_usd` and `total_gross_spend_usd`**

`total_net_spend_usd` and `total_gross_spend_usd` are the two cost fields in the spend report CSV exported from Analytics on Claude Team and Enterprise plans. `total_net_spend_usd` is net spend: the cost in USD after any discounts, credits or negotiated rates are applied, which is what the organization actually spent. `total_gross_spend_usd` is gross spend: the cost in USD before any discounts or credits.